**Checking, completing and counting JQL in Jira Cloud**

To validate a JQL query (JQL is the query language of Jira search) and see its parsed structure, send `{"queries":["..."]}` to `POST /rest/api/3/jql/parse`. Autocomplete draws on `GET /rest/api/3/jql/autocompletedata` for fields, functions and reserved words, and on its `/suggestions` subpath for field values, given `fieldName` and `fieldValue`. Counting matches needs a separate call, since `/rest/api/3/search/jql` supplies no total. For that, the `jira-api` skill of Anthropic's Jira plugin (anthropics/claude-tag-plugins) names a fast but approximate endpoint that takes `{"jql"}` and answers `{"count"}`: `POST /rest/api/3/search/approximate-count`.